A technical writer drafts tutorials with Claude Code. She wants useful project context kept without writing it down herself, and she is tired of dragging her mouse across the terminal to grab either one snippet or an entire answer.

Claude Code 2.1.59 introduced auto-memory, in which Claude automatically saves useful context. She manages what is saved with `/memory`.

That release also added the `/copy` command. When code blocks are present, `/copy` shows an interactive picker in which she selects an individual code block or the full response. Since she nearly always wants the whole answer for her drafts, a later addition suits her. Version 2.1.63 put an "Always copy full response" option in the picker. Once she selects it, future `/copy` commands skip the code block picker and copy the full response directly.